**Review comments on a draft rollout plan for Claude Enterprise domain claiming**

The plan uses domain claiming, the Enterprise feature that migrates existing Claude accounts on verified company domains into the Enterprise workspace. Four lines need changes.

> "We'll claim our three domains one per week."

That schedule won't work. Each phase needs its own claim, and each claim must finish its 30-day window before the next can begin. If you can, verify all three domains before initiating a claim, so that a single claim and a single deadline cover every account.

> "The claim will also pull in the design group's Team plan accounts."

Remove this. Team plan accounts can't be claimed. Only individual accounts on Free, Pro, and Max are eligible.

> "Enable both SCIM and JIT provisioning to be safe."

Pick one provisioning method. They shouldn't be enabled simultaneously, and if both are active SCIM takes precedence. If you go with SCIM, add a note that provisioned accounts are linked to migrated accounts by email match.

> "Tell staff that everything carries over automatically."

Carrying work over is a choice that each person makes by signing in during the window. **Merge and join** brings existing chats, projects, files, and memory into a new account in the Enterprise workspace, while **Join fresh** starts a clean Enterprise account. Describe both options in the announcement. Also state the exception if it applies: in an organization with HIPAA readiness or customer-managed encryption keys (CMEK) turned on, the domain can still be claimed and people are still notified, but they can only join fresh, and nothing from their personal accounts moves over.